**Q: Every task I throw at my Agent Skill passes, but they're all tasks I thought of. What's the recommended way past that?**

Bring in your team, since their feedback addresses gaps in your own usage patterns. Share the Skill with teammates and observe how they use it. Put three questions to them: "Does the Skill activate when expected? Are instructions clear? What's missing?" The first checks whether Claude picks the Skill up for the right tasks, the second checks the wording, and the third looks for absent content. Finally, incorporate the answers into the Skill so it covers uses that your own habits didn't reach.